A ski-resort app has a lead agent that passes lift-status questions to one helper. Its developer wrote a team configuration that lists the helper and says nothing else, believing that whatever goes unmentioned stays off.

On the `multiagent_20261001` type in Claude Managed Agents (beta), that belief is wrong for dynamic workflows, the feature that lets an agent write a program running many agents in phases in the background. Enabled is the default, so a block with no `workflows` member has them on. Two explicit values control the switch:

```json
{"type": "multiagent_20261001", "workflows": {"type": "enabled"}}
```

```json
{"type": "multiagent_20261001", "workflows": {"type": "disabled"}}
```

Turning them off requires the second form. Writing out the first is good practice even though it matches the default. With workflows on, the agent needs a `system` prompt line saying when to start a run, and the session needs a budget.